To call a competitor list complete, Claude must show breadth of method, a lack of new names and full coverage. Coverage runs from same-target and standard-of-care drugs through Phase I/II/III pipeline, withdrawn or failed programs, programs outside the US, and those of private companies and academic sponsors. The check for new names uses queries like "[target] pipeline" and "[indication] competitive landscape [current year]". Methods include fully paged registry searches by indication, ChEMBL searches on the subject drug's target and related pathway targets, sponsor searches, and web searches for landscape overviews and treatment guidelines. Anthropic's asset-comps skill (anthropics/life-sciences) calls this state saturation.